**New to this. Could someone show a full example of custom pricing for Sonnet 4.6 on a Claude apps gateway, with a discount on top?**

This `gateway.yaml` snippet sets Sonnet 4.6 rates for an upstream named `bedrock-eu`, then meters every amount at 85%:

```yaml
pricing:
  multiplier: 0.85
  overrides:
    - upstream: bedrock-eu
      model: claude-sonnet-4-6
      input: 3.30
      output: 16.50
      cache_read: 0.33
      cache_write: 4.125
```

An upstream is a place the gateway sends inference, and `bedrock-eu` must be the name of one you configured. Rates are USD per million tokens. The multiplier applies to list-priced amounts as well as this row. You need Claude Code v2.1.227 or later on the server, with an `admin:` block or, from v2.1.268, a `managed:` block with at least one policy.